"I exported the variables and nothing changed," reports the engineer deploying a Java app that writes sailing-weather briefings with Claude. The monitoring settings in the shell seem to have no effect.

Two rules of the Anthropic Java SDK are worth checking. First, a client reads the OpenTelemetry tracing environment variables only when it is built with `fromEnv()`:

```java
var client = AnthropicOkHttpClient.fromEnv();
// or, when the builder is needed:
var other = AnthropicOkHttpClient.builder().fromEnv().build();
```

A builder chain that omits `fromEnv()` leaves those variables unread. Second, Java system properties take precedence over the environment. The properties are `anthropic.openTelemetry`, `anthropic.openTelemetryTracesContentMode` and `anthropic.openTelemetryTracesMaxContentBytes`. If the launch script sets one of them, its value wins over what the shell exported. The engineer therefore confirms that the client is built with `fromEnv()` and then looks for these three property names in the JVM's startup arguments.